**Secure token storage in MCP**

Secure token storage is required on both sides of a Model Context Protocol (MCP) connection. The 2026-07-28 authorization specification says clients and servers MUST implement it and MUST follow the OAuth best practices outlined in OAuth 2.1 Section 7.1. The requirement addresses token theft. An attacker may obtain tokens that a client stores, or tokens that a server caches or logs, and can then reach protected resources using requests that resource servers see as legitimate.